Right alignment in a tear-sheet table from the S&P Global plugin requires two conditions at once. The body cell must not be in the first column, and its text must still read as a non-empty number after commas, dollar signs, percent signs and parentheses are removed. A value such as "4,916" or "(2.3%)" in a later column qualifies, while text cells and all first-column cells stay left-aligned. The tear-sheet skill's `createTable` makes the decision with its `isNumeric` helper:

```javascript
const align = colIdx > 0 && isNumeric(cell)
  ? AlignmentType.RIGHT
  : AlignmentType.LEFT;
```